**The `organization_id` parameter and the read allowance**

`organization_id` on a Plugins API read has a specific rate-limit rule in Claude Enterprise. The read is charged to the organization in which the API key was created. When the key has no organization of its own, the charge goes to the parent organization's limit instead. The allowance in question is the read limit of 300 requests per minute, which applies per organization.